**Reusing one paging helper for the directory lists**

Code written to page through an organization's users in the Claude Compliance API also works for roles, groups and group members. Those three list endpoints return the same envelope as the users list: records under `data`, a `has_more` flag and a `next_page` token. The helper collects `data`, checks `has_more`, and while it is `true` repeats the request with the token passed along unmodified. The shared request parameters behind this are `limit` and `page`.